The discover-brand agent in Tribe AI's Brand Voice plugin searches connected platforms for brand materials and returns its discovery report via the Task tool. Under its notes on integration with other skills, the `discover-brand` skill tells Claude to pass that report directly to the guideline-generation skill as structured input. Doing so replaces the need for users to gather sources manually.